**Q: I'm new to the Claude API. Some of my tasks are easy and some are hard, often within one chat. Is there a dial for spending less on the easy parts?**

Look at the effort parameter. It offers levels that trade cost against quality, so you can match the level to what a task needs. Effort also interacts with thinking, which means the two should be planned together if your model thinks. You aren't held to one level for a whole chat: there are two ways to change effort mid-conversation, and Anthropic's effort documentation describes both. Per-message effort, which is requested with a system message and a beta header on supported models and platforms, has additional documentation of its own.